Slow responses cost the real estate software company AppFolio users early in its generative AI work: adoption fell, and testing tied the weaker engagement to latency. The fix had two parts, a new model and some changes to AppFolio's infrastructure. According to Teddy Ho of AppFolio, quoted in Anthropic's case study, the combination greatly improved latency and "almost tripled" adoption. The model was Claude 3 Haiku.